**References used by `/analyze-fx-carry`**

The `/analyze-fx-carry` command in the LSEG Financial Analytics Plugin, found in the anthropics/financial-services repository, refers to two companion resources. One is the fx-carry-trade skill, which holds domain knowledge on carry frameworks and risk metrics. The other is CONNECTORS.md, which the command cites for the tools that are available. The command file itself sets out the workflow for evaluating an FX carry trade on a currency pair.